# Recipe: Moving Form Instructions Out of an Overgrown SKILL.md

**Problem.** A PDF Agent Skill began as one `SKILL.md` file, and its body is now close to 500 lines. Staying under that length gives optimal performance, so content should move into separate files.

**Step 1: keep the core.** Leave the two original parts in place: YAML frontmatter between `---` lines with `name` and `description`, and a Markdown body with an overview and quick start.

**Step 2: add pointers.** Mention each new file by relative path and state when Claude should read it.

````markdown
---
name: pdf-processing
description: Extract text and tables from PDF files, fill forms, merge documents. Use when working with PDF files or when the user mentions PDFs, forms, or document extraction.
---

## Overview
For advanced features and detailed examples, see ./reference.md.
If you need to fill out a PDF form, read ./forms.md and follow its instructions.

## Quick Start
```python
from pypdf import PdfReader

reader = PdfReader("document.pdf")
print(f"Pages: {len(reader.pages)}")
```
````

**Step 3: create the files.** With the main file at `pdf/SKILL.md`, the pointers refer to `pdf/reference.md` and `pdf/forms.md`. Advanced features, detailed examples and additional libraries go in the first. Claude loads either file only when it is needed.

**Step 4: let the forms file branch.** A bundled file can tell Claude to run a script and pick instructions from the outcome. Anthropic's `forms.md` opens by having Claude run `python scripts/check_fillable_fields <file.pdf>` from the file's directory, then directs it to "Fillable fields" or "Non-fillable fields". Under the first heading, the command to run is `python scripts/extract_form_field_info.py <input.pdf> <fields.json>`.